An email to a big-spending customer who has gone quiet and just posted a one-star review reads as a mailing list. For that reason a call from the owner is the suggested way to reach her. The customer in question, Dana R., had spent about USD 9,000 with the sample business Okonkwo Mechanical, and owner Ray chose to call. This advice appears in the win-back step of the example report for Anthropic's review-reputation skill, which belongs to the small-business plugin.